A recruiter messages Claude privately in Slack several times a day and types the same model request at the top of every new chat.

Claude Tag offers a standing choice for this. In Slack, she opens the Claude app's **Home** tab, which contains a model selector for one-to-one direct messages as long as model selection is enabled for her organization. Direct message conversations she starts afterward use whatever she picked. Conversations that are already running aren't affected by the selector; for one of those, she asks Claude to switch inside that conversation. If the Home tab shows no selector, model selection may not be enabled for her organization. Claude Tag is available on Team and Enterprise plans.